**Installing, seeding, deploying and prompting the inventory agent**

To ask the workshop's inventory agent a one-off question, pass the prompt on the command line:

```bash
uv run stockpilot --agent starter "What's the stock for SKU-0042?"
```

Putting that agent on Claude Managed Agents takes `uv run deploy starter`, which is idempotent. Fresh data comes from `uv run seed`. For dependencies, anyone looking for a requirements.txt will find none, since `uv sync` works from `pyproject.toml`. These commands belong to StockPilot, the `uv`-managed project for Workshop W5 at Code with Claude 2026.